Treat `period_to_date_spend` as informational rather than transactional. This Claude Enterprise Spend Limits API field gives a member's spend accrued since the current `period` started, as a string in minor currency units. It can carry a fractional part, as in `"41280.125"`. When the spend reading is temporarily unavailable, the field might show `"0"`, so that value alone does not prove the member has spent nothing.